It is late Friday when a legal operations coordinator at a publishing house learns that a demand letter has arrived over a cover photograph. Whatever the lawyers decide later, she wants to know which housekeeping steps to confirm now.

The cease-desist skill in Anthropic's claude-for-legal ip-legal plugin ends its triage memo for an incoming cease-and-desist letter with an "Immediate actions" checklist of five items: whether a legal hold has been issued, whether the matter has been created in the log, which counsel is assigned, whether insurance has been tendered, and who handles internal escalation and when. The template shows the answer each one expects:

```markdown
- [ ] Legal hold issued — [yes/no]
- [ ] Matter created in log — [yes/no/TBD]
- [ ] Counsel assigned — [who]
- [ ] Insurance tendered — [yes/no/N-A]
- [ ] Internal escalation — [who/when]
```